When a request arrives through an MCP tunnel on Claude Platform (research preview), its hostname decides which upstream Model Context Protocol (MCP) server receives it. The component that makes this choice also checks upstream IP addresses against an allowed range and ends the inner TLS connection that starts at Anthropic's back end. Anthropic supplies this routing component, called the proxy, and you run it in your own network.